Halfway through setup, a graduate student's script stopped with an error, and he worries that starting it again will fill his workspace with duplicates. The bootstrap script for the Code with Claude workshop "Agents that remember" is idempotent, meaning it is built to be run more than once. On a repeat run of `./scripts/bootstrap.sh`, it skips downloading the preview `ant` CLI if `./ant` already exists, and it finds and reuses the agent and environment by name. The one thing a re-run adds is new history sessions. If the script keeps failing, he has a fallback: the underlying commands are in `scripts/bootstrap.sh`, and the workshop suggests opening that file and running them one at a time.